# Decision guide: which body to send when changing Google-managed data controls

Update Google-Managed Project Data Controls, a beta endpoint of the Claude API, manages two controls on a Google Cloud project for Claude on Google Cloud's Agent Platform. `cmek` governs customer-managed encryption keys and `storage` governs customer-owned storage. Each is optional in the body. Include the one to be changed, or both, and omit any control that should stay untouched.

| Goal | What to send |
|---|---|
| Turn on keys, or replace one region's key | `cmek` with `type: "enabled"` and an External Key ID (`ekey_...`) under the region code in `external_key_ids` |
| Remove one region's key | `cmek` with `type: "enabled"` and `null` for that region |
| Remove all keys and turn the control off | `cmek` with `type: "disabled"` |
| Turn on storage, or replace one region's bucket | `storage` with `type: "enabled"` and an object with `project_number` and `bucket_name` under the region code in `buckets` |
| Remove one region's bucket | `storage` with `type: "enabled"` and `null` for that region |
| Remove all buckets and turn the control off | `storage` with `type: "disabled"` |

Both maps are optional and keyed by region codes such as `us` or `eu`. A region absent from a map keeps its key or bucket.

**When `null` does not fit.** An enabled `cmek` control needs a key in at least one region, and an enabled `storage` control needs a bucket in at least one region. Removing the last one calls for `type: "disabled"`.

**Choosing a bucket.** Each bucket can serve a single region only.

**Choosing a key.** An ID that matches no active External Key of the organization returns HTTP 400 with `external_key_not_found`. A key held by a key management service that the endpoint does not take returns HTTP 400 with `external_key_provider_mismatch`, and that message names the accepted service. Both messages identify the field.